**Setting a client-wide timeout with anthropic-sdk-typescript**

Giving a client a default timeout became possible in Anthropic's TypeScript SDK on 2023-08-23. That release, version 0.6.1, also added a type export named `RequestOptions`. An extra header in requests from the client dates from 2025-02-24: version 0.37.0 started sending it, under the name `X-Stainless-Timeout`.